**Pull request description: adopt `code_execution_20260521` in the Skills client**

*Context.* Our Python service calls the Claude Messages API with Agent Skills, Anthropic's pre-built expertise for creating documents. Code execution is a requirement for Skills, so each request that lists Skills in `container` also declares the code execution tool in `tools`.

*Change.* The tool's versioned `type` moves to the one used in Anthropic's Agent Skills examples. The name stays `code_execution`.

```python
# before
tools=[{"type": "code_execution_20250825", "name": "code_execution"}]
# after
tools=[{"type": "code_execution_20260521", "name": "code_execution"}]
```

*Was the old value wrong?* No. Skills work with both versions, since any current version of the code execution tool meets the Skills requirement. The aim is only to match the published examples. Anyone who picks another version later should copy its `type` string from the code execution tool page.

*What is left untouched.* The code that finds generated files stays as it is, because it parses the result types that current tool versions return:

```python
for block in response.content:
    if block.type == "bash_code_execution_tool_result":
        if block.content.type == "bash_code_execution_result":
            for output in block.content.content:
                file_id = output.file_id
```

Reviewers may wonder why the block names mention Bash. The tool runs a Skill's code by way of its Bash sub-tool, which is why the parser looks for `bash_code_execution_tool_result` blocks. Inside such a block, each generated file appears as a `bash_code_execution_output` item. The loop checks the block's type and then the type of its content before it touches `output.file_id`.

*Review request.* Please confirm that no Skills request lost its `tools` argument in the edit.